# Whose access a Claude Tag session uses

Claude Tag is Anthropic's Slack app that starts a Claude Code session when someone tags `@Claude` with a task. The two products share an engine but differ on identity. Claude Code acts with the credentials of the person running it. In Claude Tag, the credentials depend on where the conversation takes place: a channel or a direct message.

## Channels

In a Slack channel, Claude has credentials of its own, which are service accounts that an admin provisions. Two consequences are easy to observe. When Claude queries a connected service, the query runs with the channel's credentials, whoever asked for it, so an engineer and a product manager who put the same request in the same channel are served through the same access. When Claude opens a pull request, it comes from the Claude GitHub App and not from the person who tagged Claude.

Personal access can enter a channel in one limited way. Connectors are the integrations a person has added to their own claude.ai account, as distinct from the connections an admin sets up for a channel. Claude can use a person's connectors in a channel for that person's own requests, and only after that person allows it.

## One-to-one direct messages

A one-to-one direct message with Claude runs on the sender's own claude.ai account. The session uses the connectors that person added to the account, in place of the connections an admin set for the channel. For someone accustomed to Claude Code working under their own credentials, the direct message is the closest match that Claude Tag offers.